In a Claude Enterprise rollout, one member's work with Claude can grow into a workflow that colleagues reuse. If little of that is happening, an admin checks whether the organization's governance posture allows transformative work to spread. The analytics signal that tracks this compounding is the count of skills and/or projects in use, a depth signal since it reflects reliance on Claude rather than the number of members using it.